**Can I delete my null check around `request.baseUrl()`?**

*Cleaning up after a Java SDK upgrade. We guard against a null from `HttpRequest.baseUrl()`, and elsewhere we hand the builder an `Optional<String>`. What survives?*

The null check can go. In the Claude API Java SDK release for API version `2026-10-21`, the getter `HttpRequest.baseUrl()` still has the return type `String`, and that string is never `null`.

The builder call needs a rewrite, because the builder became stricter in two ways. The `baseUrl(Optional<String>)` overload is removed, and `baseUrl(String)` no longer accepts `null`. Resolve your `Optional` to an actual URL first, then pass the string, for example `.baseUrl("https://api.anthropic.com")`. Skipping the call isn't a workaround, since `build()` throws an `IllegalStateException` when the base URL is missing.